"Processes data" names no file type and no situation in which an Agent Skill should be used, and the same gap shows in "Helps with documents" and "Does stuff with files". All three are too vague. An author fixes the problem by stating the Skill's capabilities, adding the specific triggers or contexts for using it, and working in key terms. Both halves, the what and the when, go into the `description` field in the frontmatter of `SKILL.md`, which Claude uses to discover the Skill.